A team building a warehouse assistant wants it to launch a stock reconciliation job on another system and pause until the numbers come back. They began drafting their own pause tool and wonder whether the platform already defines one.

It does. Async tools on the Messages API let an application mark a slow custom tool call as still running and deliver its result later, on Claude Opus 4.8 and newer models, with no beta header of their own. Claude pauses by calling the wait tool, declared as an entry in the request's `tools`:

```json
{ "type": "wait_20261101", "name": "wait", "max_wait_seconds": 600 }
```

Two values are fixed: `type` is always `wait_20261101`, and `name` is always `wait`. The third, `max_wait_seconds`, is optional and gives the longest duration of a single wait. The application answers each `wait` call itself, so the pause happens in the team's code.